Every code review on Samuel's React team seems to repeat the same remarks about how the team builds its interface. As tech lead, he would like those habits written down as guidelines in place of living in a few people's heads.

One command in the Figma plugin for Claude Code, the plugin that connects Claude Code directly to Figma design files, addresses this:

```
/create-design-system-rules
```

It generates custom guidelines that encode a team's development conventions. The guidelines are custom, so they reflect Samuel's team in particular. The plugin's marketplace listing also gives a related example prompt in plain language, which happens to match his stack: "Create design system rules for my React project". Samuel can run the command to produce the guidelines that he wants.